The owner of a bicycle repair shop runs a Ruby app for work orders. A local Model Context Protocol (MCP) server exposes parts lookups, a quote-writing prompt and torque spec sheets, and he wants Claude to draw on all three.

Since the app manages that connection itself, the Anthropic Ruby SDK's client-side MCP helpers fit. They convert MCP types to Claude API types and use the official `mcp` gem, so add both gems:

```bash
bundle add anthropic mcp
```

The helpers sit under `Anthropic::Mcp`:

- `Anthropic::Mcp.tools(tools, mcp_client)` converts the parts lookups to Claude API tools for the SDK's tool runner.
- `Anthropic::Mcp.message(message)` converts one prompt message to Claude API format.
- `Anthropic::Mcp.resource_to_contents(resource)` converts a spec sheet to message content.
- `Anthropic::Mcp.resource_to_files(resource)` converts it for file upload instead.

The two resource method names end in the plurals `contents` and `files`.